`@Claude connect`, the Slack message that asks for a Claude Tag pairing code, is sensitive to the channel where it is sent. In place of a code, it may return a message about guests or about the channel being shared across workspaces. In either case, send it again from a channel that meets two conditions: it has no guests, and it belongs to a single workspace.